Instead of naming a geography in every API call, a team on Claude Platform on AWS can configure one for the workspace, so that requests which leave the choice open pick it up. That workspace value is `default_inference_geo`, and it takes effect only for requests sent without `inference_geo`, the per-request parameter available on Claude 4.6 and later models. A second control at the workspace level, `allowed_inference_geos`, is offered on the platform as well.